An online forum written in PHP lets Claude moderate threads, and an admin should be able to veto a thread deletion without editing the delete function.

The Claude SDK tool runner (beta) yields each assistant message before tools run, and some SDKs allow a take-over at that point. Inspect the tool call in the yielded message, then send the assistant message and a `tool_result` for every call yourself:

```php
$runner->pushMessages(
    ['role' => 'assistant', 'content' => $message->content],
    ['role' => 'user', 'content' => $toolResults]
);
```

Here `$toolResults` holds one `tool_result` per call. Pushing only the assistant turn leaves the tools running. Limit the number of turns when taking over.

A take-over stops the function in PHP, TypeScript, Java and Ruby. In Python and C# the function still runs, and Go has no take-over, so gate inside the function there. The manual loop remains the recommended design for human approval.